**Legacy harness, one browser command per API exchange, and a rewrite isn't happening this quarter. Are we locked out of Claude's browser use tool?**

You can still use it. The tool (`browser_toolset_20260801`) may return several member calls in a single turn, known as a batch action, but a request setting turns that off. Set `disable_parallel_tool_use` to `true` inside `tool_choice` on your Messages API request, and Claude returns at most one member call per turn. The price is more round trips: a click, type, and Enter sequence that could have arrived as one batch is spread across separate turns. Each call still needs its `tool_result` in the next `user` message, matched by `tool_use_id` and echoing `toolset_name`.